**Q: Our Corp Dev tear sheets keep creeping onto a third page. Does the S&P Global skill say anything about why that happens and how long the fit bullets should be?**

It does. The Corporate Development (Corp Dev) reference in S&P Global's tear-sheet skill says that Strategic Fit Analysis outputs frequently balloon to 5-7 sentences per bullet, and it names this as the primary driver of page 3 spillover. Its rule is 2-3 sentences per bucket, described as "a hard constraint, not a suggestion." Each bullet should front-load the insight and then support it with one specific data point. If a bullet runs past 3 sentences, Claude is told to move the excess detail to Integration Considerations, a later part of the tear sheet.